Sandbox pods from the `cma-sandboxes` Helm chart, which gives each Claude Managed Agents (beta) session its own pod on your Kubernetes cluster, run the `ant` CLI worker. These pods support memory stores with the default sync settings. They don't support custom tools, a limit that is worth checking against an agent's needs before adopting the chart.